**Tunnels REST API: what it does and what it accepts**

The Tunnels REST API manages MCP tunnels on Claude Platform (research preview) at `/v1/tunnels`. It creates, lists and archives tunnels, registers certificate authority (CA) certificates, and reveals or rotates the tunnel token. All endpoints require an access token obtained through Workload Identity Federation (WIF) with the `workspace:manage_tunnels` scope. Admin API keys are not accepted. A tunnel in Claude Enterprise has its own tunnel credentials.